**Running Claude Code batch work outside a git repository**

Some setups get their agent worktrees from a hook instead of from a git repository. For those setups, Claude Code 2.1.281 (September 23, 2026) removed a restriction on one slash command, which had worked only inside a git repository until then. As long as a WorktreeCreate hook was the thing providing the worktrees for the agents, the command could run there as well. The command in question was `/batch`.